Shopping a Big Cartel storefront on mobile is made easier by accessible product cards, calls to action that are nonblocking, and clearer paths through the home page and categories. Those three improvements are the work of one skill in the Claude marketplace plugin BigCartel Sales & CRO Skills - Automations.app, and its name is improve-big-cartel-mobile-navigation.